Copying a remote MCP server's URL and headers by hand is unnecessary when the server publishes a Server Card, a JSON description of those settings. The MCP Inspector CLI accepts the card's own address, and given an MCP endpoint address it tries `/server-card` beneath it. Picking a server out of a domain's AI Catalog is not possible this way, since that selection depends on the picker in the web client. The flag is `--server-card`:

```bash
mcp-inspector --cli --server-card https://example.com/mcp --method tools/list
```